A Premium seat is the higher of the two seat types on Anthropic's Claude Team plan for scientists. Its promotional price is $15 per month, while the regular price is $100 per month. The seat carries everything that the Standard seat includes and adds two things: 5x more usage, to which extra usage limits apply, and higher limits for long-running analyses.